**The three tiers of objectives and endpoints in the NIH/FDA protocol template**

Anthropic's anthropics/healthcare GitHub repository contains a Claude Code skill called clinical-trial-protocol, and one of its assets is FDA-Clinical-Protocol-Template.md, a suggested format for Phase 2 and 3 trial protocols. In the template, an objective is the purpose of a study stated as a scientific question, and an endpoint is a specific measurement or observation that assesses the effect of the study intervention. Section 3, Objectives and Endpoints, pairs the two in a table with three columns: Objectives, Endpoints, and Justification for Endpoints. The rows fall into Primary, Secondary and Tertiary/Exploratory tiers, and at every tier the writer briefly explains why the endpoints were chosen.

At the top sits the primary objective, the trial's main question. It generally drives statistical planning, for instance the calculation of a sample size that provides appropriate power for statistical testing. Its partner, the primary endpoint, is the basis for concluding that the study met its objective, or in the template's phrase, "the study wins." The template therefore asks that it be clearly specified and that its importance and role in analyzing and interpreting results be defined. Phase 2 and 3 trials often set primary objectives, and so primary endpoints, to demonstrate effectiveness.

Secondary objectives are goals that yield further information on use of the intervention. Their endpoints may concern efficacy, safety or both, and may either support the intervention's effect on the primary endpoint or show additional effects on the disease or condition.

Tertiary/exploratory objectives help explain or support findings of the primary analyses and suggest hypotheses for later research. Their endpoints should still be specified. They may include clinically important events expected to occur too infrequently to show a treatment effect, or endpoints thought less likely to show an effect.